**Troubleshooting: the plugin has a `served_version_id` but no users**

Colleagues report that a plugin is missing, although your script created it with the Claude Enterprise Plugins API and a version is being served. Check access next, because serving alone makes nothing available. If nobody has set a default on the plugin's marketplace, the plugin has inherited `not_available`. The plugin object shows the organization-wide value in `organization_installation_preference`, and `organization_installation_preference_inherited` says whether it comes from the marketplace default. The control involved is the plugin's installation setting.